**A 400 when adding a workspace to a telemetry destination**

A 400 response from the Claude API while adding a workspace to a telemetry destination can mean that the destination keeps no workspace list. In that situation the per-workspace call, Add a Telemetry Destination Workspace, is the wrong tool, and the way to alter the destination's coverage is to update its `workspaces`. The destinations that behave this way are the ones whose `workspaces.type` is `all`.